**Handover note to the engineer taking on our Helm MCP tunnel installs (Claude Enterprise)**

You now run the tunnel stack, so you are one of the two people who start a compromise response. The other is an Owner or Primary Owner. They begin by archiving the tunnel while you begin by saving the logs. The steps that name the Owner are theirs. The rest are yours, along with the commands in each cluster and host.

Keep this command within reach:

```bash
for p in false true; do
  (umask 077; kubectl logs -n mcp-tunnel -l app.kubernetes.io/instance=mcp-tunnel --previous=$p \
    --all-containers --prefix --timestamps --tail=-1 --ignore-errors --request-timeout=20s >> ~/tunnel-logs.txt)
done
```

The loop collects logs with `--previous` set to `false` and then `true`, adding both results to `~/tunnel-logs.txt`. Give it no more than 1 minute. When a second install is involved, send its output to another file name.

Check the install name before you paste anything. Unless a step says otherwise, the Helm commands are written for `values.yaml` and an install called `mcp-tunnel`. For an install with another name, substitute that name for `mcp-tunnel` in every step and command of the response.

Treat the log files as sensitive and copy each one to a safe system. If the copy would delay stopping the stack, stop the stack and finish the copy straight afterward.

Know where your work pauses. Once the logs are saved, you continue only for a tunnel that has been archived. The check of each tunnel is the exception, and it can go ahead without an archive.